A bakery owner is renaming several pages on her website. She needs the old addresses to forward to the new ones, wants a copy of the database first, and would like to see each step before it happens.

Her site is hosted on AI Server, Opus Growth's own website hosting. According to the Opus Growth listing in the Claude marketplace, the connector can create an AI Server site, deploy and edit its files, manage DNS verification and mail records, set 301 redirects, and back up or restore the site's database. A 301 redirect permanently forwards one address to another. Every change returns a preview first and applies only with `confirm=true`, after the user approves it. She can therefore ask for the database backup, file edits and redirects, and approve each change from its preview.